**Strict tool call missing from a Claude response**

*Strict tools, response stopped early, expected calls are gone. On a stream one block never closed. Why?*

That is how strict tool use (`strict: true` on a tool) handles an early stop on the Claude API. A strict tool call that doesn't match its schema is left out of the response, and the calls that come after it are dropped too. When you stream, the block for that call can remain open.

Gate execution on the stop reason, and run tools only when `stop_reason` is `tool_use`. With any other value, the list of calls may be missing entries, and your stream handling can't rely on every block closing.